`"citations": {"enabled": True}` is the Python setting that makes the Claude Messages API return supporting passages for a document. It belongs inside the `document` content block, next to `source`, `title` and `context`. The question travels in its own `text` block within the same user message.

```python
client = anthropic.Anthropic()

response = client.messages.create(
    model="claude-opus-5-6",
    max_tokens=1024,
    messages=[
        {
            "role": "user",
            "content": [
                {
                    "type": "document",
                    "source": {
                        "type": "text",
                        "media_type": "text/plain",
                        "data": "The grass is green. The sky is blue.",
                    },
                    "title": "My Document",
                    "context": "This is a trustworthy document.",
                    "citations": {"enabled": True},
                },
                {"type": "text", "text": "What color is the grass and sky?"},
            ],
        }
    ],
)
print(response)
```